Event order on the session-level stream of a Claude Managed Agents (beta) session can put the list of pending calls ahead of the calls themselves. A client might read an ID before the matching `agent.tool_use`, `agent.mcp_tool_use`, or `agent.custom_tool_use` event has shown up, and a `user.tool_confirmation` sent for it at that point can fail with a 400 error. The early list is `stop_reason.event_ids` on a subagent's `session.thread_status_idle` event.